**Help desk ticket: "What does the Analyst role allow, and can you change it?"**

*Request.* A team lead in our Claude Enterprise (claude.ai) organization wants to know what a custom role named Analyst permits, who sits in the group that carries it, and whether one permission and one person can be added today.

*Reply from the admin tooling team.*

For the permissions, we start with `GET /v1/organizations/rbac_roles` on the Admin API to list custom roles and find the ID. `GET /v1/organizations/rbac_roles/{rbac_role_id}` reads that one role, and its `/permissions` sub-path shows what it grants. An Enterprise Admin API key with the `read:members` scope is accepted for all three. The cURL request carries two headers, `x-api-key` for the key and `anthropic-version` for the API version, both filled from shell variables here:

```bash
curl "https://api.anthropic.com/v1/organizations/rbac_roles/$RBAC_ROLE_ID/permissions" \
  -H "x-api-key: $ANTHROPIC_API_KEY" \
  -H "anthropic-version: $ANTHROPIC_VERSION"
```

For the people, `GET /v1/organizations/rbac_groups/{rbac_group_id}/members` returns the group's members.

Adding your colleague is something we can script: a `POST` to `/v1/organizations/rbac_groups/{rbac_group_id}/members` does it. If she moves teams later, `DELETE /v1/organizations/rbac_groups/{rbac_group_id}/members/{user_id}` takes her out of the group. Group reads use the `read:rbac_groups` scope and group writes use `write:rbac_groups`.

The extra permission is a different matter. No Admin API call edits a custom role or changes which groups it is attached to; the API only reads that information. We have passed that part of the ticket to an administrator, who will make the edit in claude.ai organization settings (https://claude.ai/admin-settings).